A postdoc in a molecular biology lab spends most of her week reading papers, running data analyses and drafting protocols, leaving little room for a second project. She asks her advisor whether any tool takes on that repetitive load at a level she could trust.

Her advisor names Biomni, a Stanford-developed platform that automates literature reviews, bioinformatics analysis and experimental protocol design. Anthropic's November 2025 article "Building AI agents for startups" said Biomni compressed scientific research analysis from three weeks to 35 minutes (800x faster) while maintaining human-level performance on biomedical benchmarks. It also said Biomni's cloning experiments were validated as equivalent to 5+ year expert work. According to the article, researchers who previously spent 80% of their time on repetitive tasks can now pursue multiple research threads simultaneously.